The Admin API can be used for steps 3 and 4 of the Claude Platform setup for offering Enterprise Frontier Safeguards (EFS), which are connecting the bucket and creating the workspace. With this method, the company follows the Admin API steps for customer-owned storage. The requests need a credential from the "Authenticate your requests" instructions, and the credential meant for onboarding calls is the wrong one here.